A team that wants Claude to issue several tool calls per turn in either Managed Agents or the Messages API has three platforms that list both. All models are covered in each case, though the Managed Agents route is in beta while the Messages API route is listed as available. The platforms offering parallel tool use this way are the Claude API, Claude Platform on AWS, and Claude Models on Google Cloud (Anthropic managed).